The whistleblower sources checklist of the internal-investigation skill, in the employment-legal plugin of Anthropic's claude-for-legal repository, contains two comparative items. Item 6 is comparator data, which here means how similarly situated employees who did not engage in protected activity were treated. Item 8 is a timing analysis of how close the protected activity was to the adverse action.

```yaml
  - id: 6
    source: "Comparator data — treatment of similarly situated employees
             who did not engage in protected activity"
    status: open
    notes: ""
  - id: 8
    source: "Timing analysis — proximity of protected activity to adverse
             action"
    status: open
    notes: ""
```